A grant finder for small nonprofits resumes Claude's web research each time it stops early. To avoid looping forever, the Go developer counted every resume in the session, and now long, healthy sessions abort after a few scattered interruptions.

These interruptions are `pause_turn` stops, sent when a server-side tool hits its iteration limit. The Claude Go SDK's sample manual loop counts only consecutive ones:

```go
if resp.StopReason == anthropic.StopReasonPauseTurn {
    pauses++
    if pauses > 5 {
        log.Fatal("turn still paused after 5 resumes")
    }
    continue
}
pauses = 0
```

Declare `pauses := 0` before the loop. Each paused response raises the counter, and the sixth in a row ends the program. Any response that is not paused resets it to zero, so separate pauses across the session never add up to a failure.